**What the estate and tax brief does, compared with what it leaves to others**

The `estate-and-tax-brief` skill in Anthropic's Claude for Financial Advisors plugin prepares a meeting-ready brief that cross-checks a household's estate plan against account titling and beneficiaries. Four areas are declared out of scope, and in each the skill draws a line between the work it does and the work Claude is told to leave alone.

| Area | Within the skill | Ruled out |
|---|---|---|
| Legal questions | Flagging discrepancies for the advisor and, where appropriate, the household's estate attorney to evaluate | Legal advice or legal conclusions, stating that a mismatch is legally deficient, recommending a specific fix |
| Documents | Reporting the key estate documents and whether each is signed | Drafting or amending trust language, beneficiary forms or other estate documents |
| Tax | Presenting the prior-year look-back as reported context | Tax advice or strategy; recommending a conversion, harvest, gifting move or filing position; recomputing a figure the source system reports |
| Accounts | Creating advisor-approved follow-up tasks in the CRM | Retitling an account or changing a beneficiary designation |

The tax row rests on a distinction that the skill states directly: the prior-year look-back is "reported context, not a plan." A figure that a source system supplied is carried into the brief as that system reported it.

The accounts row defines the limit of the skill's write access. Follow-up tasks that the advisor approved are its single write. When an account does need new titling or a different beneficiary, the change happens through the custodian/CRM workflow that the advisor normally uses.